`its token file could not be written` is a Windows value of the `What failed:` line, found under **View details** on Claude Desktop's card "Claude's SSH sign-in helper isn't working on this computer". It means that the app couldn't write a file under the user's `%TEMP%` folder. Have the user try again. Don't uninstall or reset the MSIX package in response to this card, since that can delete data kept in the package.